**1M context window** is the label on one of two entries that a model gets in Claude Desktop versions before 2.31226.0 on Claude for Government, when that model offers a window of about one million tokens. In Code, the label reads **1M**. The context window is how much conversation Claude keeps in view at once. To be sure of the larger window on those versions, check that the labeled entry is selected when you start new work.